# Pull request: render numbered footnotes for Claude web search answers (Python)

**Summary.** Our chat window printed only the first `text` block of a Claude Messages API response and dropped the sources. This change joins all text blocks and adds footnotes.

**Why the old code lost content.** With the web search tool, an answer may span several `text` blocks. A lead-in like "Based on the search results, " can stand alone with no citations, while the next block contains the claim together with a `citations` array of `web_search_result_location` objects. Web search always has citations enabled, so no request setting was missing.

```python
def render(body):  # body: response JSON as a dict
    parts, notes = [], []
    for block in body["content"]:
        if block["type"] != "text":
            continue
        parts.append(block["text"])
        for c in block.get("citations") or []:
            notes.append((c["title"], c["url"], c["cited_text"]))
            parts.append(f"[{len(notes)}]")
    return "".join(parts), notes
```

**Notes for reviewers.**

- The footnote preview is sized for 150 characters, the most that `cited_text` contains.
- The three fields used here, `title`, `url` and `cited_text`, are excluded from input and output token usage.
- `render` only reads the response. The stored history keeps each citation's `encrypted_index`, a reference that multi-turn conversations must pass back.

**Why this ships now.** Citations to the original source must be included whenever API outputs are displayed directly to end users, which is what this window does. A planned feature that blends answers with our own help articles is a different case: for outputs that are modified, reprocessed or combined with our material, citations are displayed as appropriate after consultation with our legal team.